The same chart can arrive on one Claude Messages API request and be missing on another because of what else the request contains. Look at whether it includes a tool or Model Context Protocol (MCP) server that the API recognizes as a finance or health service, whether it turns on tool result clearing, and whether the tool returned the image after a fallback model had taken over. Each is among the example cases in which the MCP connector (beta, `mcp-client-2026-11-21`) may leave tool images out.